Aiko, a QA engineer, is stepping through tools that pause for client input in the MCP Inspector. One of them finishes without showing her any dialog, and she starts drafting a bug report.

The tool is `mrtr_roots`, from the Inspector's test config `test-servers/configs/mrtr-showcase-http.json`, and it is behaving correctly. That modern (2026-07-28) server demonstrates multi-round tool results (MRTR), where a tool returns `input_required` with an embedded request and the client retries the call after answering. In `mrtr_roots` the embedded request is `roots/list`. The Inspector answers it silently from configured roots, so no modal opens.

For a less ordinary sequence, Aiko can run `mrtr_edge` on the same server. Its first round carries only `inputRequests`, and the round after it carries only `requestState`. Both tools need a modern connection, so her **Protocol Era** setting should be `modern` or `auto` rather than the default `legacy`.